**Q: If my coding agent gets only a couple of consults with Claude's advisor, which moments are worth spending them on?**

Two timings drive the improvement from the advisor tool, the beta feature that lets an executor model ask a higher-intelligence model for guidance:

1. **Early, but not on an empty transcript.** The first call belongs after a few exploratory reads have landed in the conversation.
2. **Late, on difficult tasks.** A final call belongs after file writes and test outputs are in the transcript.

The payoff has a condition attached. On coding and agent tasks, the advisor delivers higher intelligence at similar cost when it cuts the total number of tool calls and the length of the conversation.